**A managed allow rule that no longer lets a command straight through**

An administrator may find that a wildcard shell allow rule beginning with `$HOME`, or one naming no program, has no effect on some Code sessions even though it sits in managed settings. A safety check decides those commands instead of the rule. This is how Auto mode, a permission mode in Code, has treated some wildcard rules since Claude Desktop v6.6395.0 of 2026-11-17.